Billing data in the Zoom Meetings API is reported at two paths: billing reports at `GET /report/billing` (`getBillingReport`) and billing invoice reports one level deeper at `GET /report/billing/invoices` (`getBillingInvoicesReports`). For usage, a developer calls `GET /report/daily` for daily usage (`reportDaily`) or `GET /report/cloud_recording` for cloud recording usage (`reportCloudRecording`). Telephone reports are at `GET /report/telephone` (`reportTelephone`). The endpoint inventory in the Zoom plugin for Claude, in the anthropics/knowledge-work-plugins repository, files each of them under Reports.

```http
GET https://api.zoom.us/v2/report/billing/invoices
```